The assistant in a spreadsheet app has a dozen tool definitions, for reading ranges, writing formulas and drawing charts, plus a page of instructions. Its developer has arranged for the instructions to be reused across requests and now wonders what extra step the tool definitions require.

None is needed. In Claude API prompt caching, a `cache_control` marker (a breakpoint) caches the rendered prompt up to the block that carries it. Because `tools` render ahead of `system`, a marker on the last system text block covers the tools and the system prompt together:

```json
"system": [
  {"type": "text", "text": "<spreadsheet instructions>", "cache_control": {"type": "ephemeral"}}
]
```

The same ordering carries a risk. The tools sit at the front of the prefix, so a different tool in the `tools` list invalidates the cache at the system breakpoint and at every later one.